**I'm writing a response parser and expected a dedicated "skill result" block type for Agent Skills output. What should I match on?**

Match on the code execution tool's Bash result types. In the Claude Messages API, the code execution tool runs an Agent Skill's code through its Bash sub-tool, and generated files are reported there. The nesting has three layers:

- a content block of type `bash_code_execution_tool_result`
- its `content`, of type `bash_code_execution_result`
- that result's own `content` list, where each generated file appears as a `bash_code_execution_output` item with a `file_id`

Current code execution tool versions return these result types, including `code_execution_20260521`. Once your parser has the `file_id`, pass it to the Files API to download the document.